Context editing and prompt caching pull against each other on the Claude API. Context editing removes old tool uses or thinking from a conversation, and every clearing pass rewrites the conversation that was cached. In the run measured for Anthropic's platform docs, it cost more than it saved. Its proper use is freeing space in the context window, and it should not be counted as a way to reduce spend.